A runnable eval for a Claude-powered app is a script or test file with five jobs. It loads the input examples, runs the app against each one, grades each output, writes per-case results to disk, and prints a summary line. That line reports the headline score together with a confidence interval, which lets a developer judge whether a difference between two runs is signal or noise.